**Q: Doesn't the diff in the privacy-legal reg-gap-analysis skill just mark each requirement pass or fail?**

No, it records more than a binary result. In the reg-gap-analysis skill from the privacy-legal plugin of Anthropic's claude-for-legal repository, the gap has three possible values: None, Partial or Full. Each requirement gets an entry covering:

- What the regulation says, quoted or paraphrased.
- What the company currently does.
- The gap rating.
- What specifically is missing, if the gap is partial or full.
- The effort to close it: policy update only, product change, vendor renegotiation or new process.
- The risk of non-compliance: regulatory penalty range, enforcement likelihood and reputational risk.